To have Claude Opus 4.8 think at all, a developer has to opt in, because this model leaves thinking off unless the Claude API request says otherwise. After opting in, prompt instructions can influence how frequently thinking is triggered. The feature is adaptive thinking, and the request enables it with this setting:

```text
thinking: {type: "adaptive"}
```